**Q: What does Anthropic actually say Claude is doing for finance firms? Is it only about investment banks?**

It is broader than that. Anthropic's guide "Claude for the financial industry" says Claude is changing how financial services teams work across a range that runs from investment banking to wealth management to insurance. The guide covers both front-office and back-office workloads. According to Anthropic, firms that adopt AI across those workloads are reporting meaningful shifts in two areas: how the hours of their analysts and specialists are spent, and how efficiently the work gets done. The firms it names as examples are AIG, IG Group, Commonwealth Bank of Australia and Moody's.